`context_windows[]`, `speeds[]` and `inference_geos[]` filter the token usage returned by the legacy Claude Enterprise endpoint `GET /v1/organizations/analytics/usage_report`. `context_windows[]` selects a context-window pricing tier, `0-200k` or `200k-1M`. `speeds[]` selects an inference mode, `fast` or `standard`. `inference_geos[]` selects an inference region: `global`, `us` or `not_available`, where `not_available` matches rows whose region is unset. The `group_by[]` values `context_window`, `speed` and `inference_geo` break out a row per value.

```http
GET /v1/organizations/analytics/usage_report?starting_at=2026-03-01T00:00:00Z&speeds[]=fast&group_by[]=inference_geo
```